**Q: I pushed `inferenceCredentialKind` = `interactive` through our MDM so Claude Desktop would use our identity provider for the LLM gateway. Isn't that all it takes?**

It takes two keys. To turn on gateway single sign-on in Claude Desktop's managed configuration, set `inferenceCredentialKind` to `interactive` and also supply `inferenceGatewayOidc`, which carries your identity provider details such as the issuer and client ID.

Leaving out the second key changes what you get. On its own, `interactive` selects a different mode, in which the gateway itself acts as the authorization server.

Add `inferenceGatewayOidc` as one key with a JSON string value. For Okta, that value looks like this:

```json
{"issuer":"https://YOUR_ORG.okta.com","clientId":"YOUR_CLIENT_ID","redirectPort":53180}
```